Under the Haiku coding block, Anthropic's coding prompt for the beta advisor tool, a Claude Haiku 4.5 executor gives the advisor model's guidance serious weight. It adapts in two cases: a followed step fails empirically, or primary-source evidence contradicts a specific claim. A passing self-test is not evidence that the advice is wrong. If data already retrieved conflicts with the advice, the executor does not silently switch; it makes one more call to reconcile: "I found X, you suggest Y, which constraint breaks the tie?"